**Saying hello to Claude over CRIS without writing a program**

A greeting can go to Claude through Bedrock's US regional endpoint, known as CRIS, from a single shell line. The line sets the region as an environment variable, then gives a regional model ID, a token limit and the message:

```bash
ANTHROPIC_BEDROCK_REGION=us-west-2 ant messages create --model us.anthropic.claude-opus-5-6 --max-tokens 1024 --message '{role: user, content: "Hello, world"}'
```

`us-west-2` falls under the `us.` prefix, so the region and the ID `us.anthropic.claude-opus-5-6` agree. The tool that makes this `bedrock-runtime` call is the `ant` CLI.